A channel shared across a Slack Enterprise Grid keeps a single Slack channel identifier in all the workspaces that see it. In Claude Tag, one of its setting values can therefore come from the same channel as it is set up under a different workspace of the Grid. The beta Claude Tag API marks that origin in the channel's `sources` object with `type: "slack_grid_channel"` (schema `BetaClaudeTagSlackGridChannelSettingSource`) and adds a `slack` field giving Slack's identifiers for the channel under the other workspace.